# Reporting and observability in the December 2026 Anthropic PHP SDK releases

An organization that uses Claude can observe its activity through usage and cost reports, analytics, telemetry destinations and client traces. Three consecutive releases of the Anthropic PHP SDK extended these areas.

## Usage and cost reports

The reports have a product filter. Claude Meetings joined that filter in 1.21.0 (2026-12-14), and Claude Science followed in 1.23.0 (2026-12-18). Chat and session tags also entered the reports in 1.21.0. In the same release, Project tag keys gained `allow_on_chats_and_sessions`, and automatic approvals of spend-limit increases began to be reported.

## Analytics

Organization plugin analytics gained plugin IDs in 1.22.0 (2026-12-16). Two per-user measures arrived in 1.23.0: counts of connector file uploads and downloads in user analytics, and each user's tagged request count in the analytics users report.

## Telemetry destinations

Version 1.22.0 added support for telemetry destinations outside beta. The beta resource was changed at the same time. It stopped sending a beta value by default, lost its deprecated fields, and ended up with the same fields as the generally available API. Callers who stayed on the beta resource were therefore affected by the upgrade too.

## Client traces

The SDK client's OpenTelemetry spans are its trace records. Version 1.21.0 added the refusal category to those spans.

A dashboard that filters cost by Claude Science and shows connector file counts requires 1.23.0, while one that only uses chat and session tags can run on 1.21.0.